**Q: I'm fairly new to the Claude marketplace and noticed that the PubMed plugin is marked "Verified." Am I right that this is about who made it, meaning Anthropic confirmed the developer's identity?**

Yes, that reading is correct. The PubMed plugin's listing in the Claude marketplace gives its developer tier as Verified, and the marketplace explains the label in these words: "Verified plugins come from developers whose identity Anthropic has verified."

The tier, as defined there, is a statement about the developer's identity. For the PubMed plugin, which is described as a "PubMed MCP server for searching biomedical literature and research articles," it means Anthropic has verified who the developer behind the plugin is.